**Task budgets: the field to omit around compaction**

A task budget is configured under `output_config.task_budget` in a Claude Messages API request, and its `remaining` value is incompatible with on-demand compaction (beta, header `compact-2026-09-04`). The API returns a 400 error in two cases: when `output_config.task_budget.remaining` accompanies the `compaction` parameter, and when it appears on any request that carries the resulting compaction block. The SDK tool runner forwards a task budget unchanged on its compaction request, so `remaining` should be left unset there as well.